# Design review: one agent or a chain of scripts for the pricing report?

Two engineers reviewed a plan for a recurring report on the prices of their company's SaaS tools, built on Claude Managed Agents, Anthropic's suite of APIs for building and deploying agents at scale.

**Reviewer:** Your draft has separate jobs for gathering prices, analyzing them and writing them up. Does it need to be split that way?

**Author:** It doesn't. An agent in Claude Managed Agents can combine those capabilities in one run. It can search the web for current pricing pages, run the cost analysis in Python inside the sandbox, use an Excel spreadsheet skill and write the executive summary.

**Reviewer:** How does the report reach the team?

**Author:** Through MCP servers, which connect the agent to services like Slack and Asana. The agent posts a link to the report in Slack and creates a review task in Asana.

**Reviewer:** Check the plan against the full list of building blocks.

**Author:** There are eight: agents, sessions, environments, tools (including custom tools on our back end), MCP, memory, outcomes and multi-agent coordination. Together they make up the fully managed, stateful agent experience. The plan has an agent definition, an environment as the sandbox, one session for each run, and MCP for delivery.

**Reviewer:** Memory is missing. It is the store that the agent reads before starting and writes to when done, and a weekly report should say what changed.

**Author:** I'll add it.